**`npm ci` and lockfiles in the hill-climbing loop**

`npm ci`, together with a lockfile, keeps the eval runner's dependencies pinned in `/claude-api hillclimb`, the loop that tunes a Claude-powered app against a fixed eval.

```bash
npm ci
```

Pinning matters because of where the loop's security boundary lies: it is the session allowlist entry for the runner command. Anything that command executes runs under the standing approval that the user granted for the session.